**Worked example: adding a second Region for non-EFS end customers on Amazon Bedrock**

A platform serves Claude to its own customers through Amazon Bedrock and offers Enterprise Frontier Safeguards (EFS), the feature that keeps retained prompts and responses in storage the customer controls. Several of its end customers have not adopted EFS, and they want to use Claude Opus 5.6.

At launch the platform operated in `us-east-1` only. Claude Opus 5.6 and the Claude Fable models can be served to end customers without EFS only when the platform's AWS account has the retention mode `aws_review`, so an engineer ran this AWS CLI command:

```bash
aws bedrock put-account-data-retention --mode aws_review --region us-east-1
```

Months later the team plans to send some of this traffic through a second Region. One engineer assumes that nothing more is needed, since the command's name refers to the account. That assumption is wrong, because the mode must be set in each Region that the platform uses. With the second Region's name stored in a shell variable, the missing step is:

```bash
aws bedrock put-account-data-retention --mode aws_review --region "$SECOND_REGION"
```

One of the end customers then asks who handles its data under this arrangement. The platform answers that any of the customer's requests that are retained are stored by Amazon and reviewed by Amazon, because the customer is not using EFS.